**Q: 400 on my second request. First turn created a message thread, second turn adds the async wait tool in `tools`. Why?**

Continue requests on a message thread (Messages API, beta) can't carry `tools`. Sending the field at all, even as `null`, is a 400, and the same goes for `system`. A conversation that uses async tools therefore has to declare the wait tool up front, on the create request that starts the thread:

```python
client.beta.messages.create(
    model="claude-opus-5-6", max_tokens=16000,
    system=SYSTEM,
    tools=TOOLS,  # your tools, including the wait tool
    messages=history + new_messages,
    thread={"type": "create"},
    betas=["message-threads-2026-08-12"],
)
```

In this Python SDK example, `SYSTEM`, `TOOLS`, `history` and `new_messages` are your own values. Later continue requests send only the new messages and omit `tools`. A replay is also a create request, so the wait tool belongs there as well.